**Is there a way to work with Squarespace from inside Claude?**

There is. The Claude marketplace lists a Squarespace plugin at claude.com/marketplace/plugins/squarespace, with an "Add to Claude" button on that page. The plugin covers two jobs. One is finding a domain name for a new idea, which includes checking whether a domain is available and what it costs. The other is running a Squarespace store's orders, products and customers. The listing sums it up this way: "Find a domain name for your next idea, and run your Squarespace store's orders, products and customers, all from Claude."